**Decision guide: what to do with each event in a Managed Agents client loop (TypeScript)**

A client for Claude Managed Agents asks several separate questions of an event from the session stream. Keeping them separate avoids one check suppressing another.

**Should my handler run?** Only if the event's ID isn't in the set of IDs already handled, which after a reconnect includes processed events read from `client.beta.sessions.events.list(session.id)`.

**Should I test for the end of the loop?** Yes, including for duplicates. The seen-ID check gates `handle(event)` and nothing else. If a duplicate triggered `continue`, a terminal event that also appeared in the history would never reach the `break`, and the loop would stay open indefinitely.

**Should a pending indicator change?** For an event that you sent, look at `processed_at`, the timestamp set when processing finishes. With `onQueued` and `onProcessed` as your own UI callbacks:

```ts
if (event.type === 'user.message') {
  if (event.processed_at == null) onQueued(event.id)
  else onProcessed(event.id, event.processed_at)
}
```

A queued `user.message` appears twice on the stream, once with `null` and once with a timestamp, and each appearance drives one of these branches.

**Which on-screen message does it belong to?** If the UI drew the message before the server assigned `event.id`, the pairing is your application's choice. Typical designs take it from what `events.send()` returns, or rely on FIFO (first-in, first-out) ordering of sent messages.